A newsroom's Python tool digests years of archived crime reporting into timelines. It asks the API to halt after condensing history and counts those halts, yet a few go uncounted and are handled as ordinary answers.

The tool uses `pause_after_compaction` in threshold compaction, a beta Claude Messages API feature (`compact_20260112` edit, header `compact-2026-01-12`), and detects pauses this way:

```python
if response.stop_reason == "compaction":
```

That test is incomplete. If safeguards block the summary, the API still pauses, but the stop reason is `refusal`. What every pause shares is a `compaction` block in the response content, so with pausing enabled the tool should search for it:

```python
block = next((b for b in response.content if b.type == "compaction"), None)
paused = block is not None
```

If `block.content` is `None`, no summary was produced, and the original messages must be kept.